**I ran `ant auth logout` to tidy up some old credentials. I figured my active profile for our self-hosted Claude Managed Agents server would carry on working as before. Does it?**

Don't count on it. After `ant auth logout`, `ant` commands stop using the active profile. If `ANTHROPIC_BASE_URL` is also unset in that terminal, a request can go to `api.anthropic.com` in place of your server, along with any key or secret it holds.

Two habits cover this. Export the URL that you logged in with:

```bash
export ANTHROPIC_BASE_URL=https://cma.example.com
```

Then pass `--profile cma-server` on `ant` commands to use the login that `cma-server-admin login` saved. The exception is `ant beta:worker`, whose commands ignore `--profile` and reach your server through the variable.